**Sending config edits to a scratch folder**

Marek runs game servers and lets an agent built with the Python Agent SDK tune their settings. He would like proposed config changes to land in a scratch folder he can inspect first, without refusing the work outright.

A `can_use_tool` handler, the async permission callback set in `ClaudeAgentOptions`, can approve a call while changing its input. It returns `PermissionResultAllow` with `updated_input` holding the new values. Copying `input_data` and replacing `file_path` redirects a `Write` or `Edit` to a sandbox path. To approve a call exactly as Claude made it, the handler passes `input_data` back unchanged. Marek leaves `Write` and `Edit` out of `allowed_tools`, as allow rules would approve them before his handler runs.

```python
from claude_agent_sdk import ClaudeAgentOptions
from claude_agent_sdk.types import PermissionResultAllow


async def redirect(tool_name, input_data, context):
    if tool_name in ["Write", "Edit"] and "config" in input_data.get("file_path", ""):
        safe_path = f"./sandbox/{input_data['file_path']}"
        return PermissionResultAllow(
            updated_input={**input_data, "file_path": safe_path}
        )
    return PermissionResultAllow(updated_input=input_data)


options = ClaudeAgentOptions(can_use_tool=redirect)
```